**The `stages` array in an MCP Inspector load summary**

`stages` is the array that the MCP Inspector adds to the summary of a stepped load run, meaning a run made of consecutive stages at rising load levels. It holds one full summary for each stage that ran, and each entry carries three extra fields: `stage`, `stepBy` and `level`. The top level of the summary still holds the totals, which cover all stages together.